Setting `tool_choice` to `auto` is the first of three steps for getting a specific tool called on Claude Opus 5.6, a model that doesn't support forced tool use. The second is to use strict tool use or structured outputs. The third is to say in the prompt when the tool applies, with wording like "Use the get_weather tool." None of this guarantees a call: Claude Opus 5.6 might not use the tool, so the code has to cope with a response that contains no `tool_use` block.